After a faulty payroll export, an HR software developer stops the responsible agent and plans to inspect last week's closed sessions "sometime tomorrow", counting on the stop to preserve the evidence.

A pause on a self-hosted Claude Managed Agents server doesn't work that way. It gives no protection to the `/workspace` volumes (the per-session file storage) of sessions that are terminated, archived, or deleted. Those volumes can be lost at any time, so the developer should copy them now by mounting each one read-only and using a tool such as `tar` that doesn't follow symbolic links.

There is a second gap if another agent, a coordinator, uses the export agent as a subagent. A coordinator that wasn't paused isn't protected either. Its sessions also don't appear in the list of the export agent's sessions; they have the agent in `agent.multiagent`.